**`"drop_block"` and the platforms that carry its beta**

`"drop_block"` is the `prefix_mismatch_behavior` value used to resend a request that failed Claude's history-editing check with the "bound to a different conversation" 400. It works only under the beta `thinking-binding-controls-2026-08-01`. Four platforms offer that beta:

- Claude API
- Claude Platform on AWS
- Bedrock
- Vertex

Foundry support is unconfirmed. The other recovery for the same 400 is to strip thinking blocks from the history and retry once.